A workspace attachment blocks user profile deletion on Claude Platform. While the end customer's user profile is attached to a workspace that isn't archived, `DELETE /v1/user_profiles/{id}` returns a `400`. You clear the block by archiving every workspace that has the profile attached, using either the Admin API, which requires admin access, or the Claude Console. Archiving is irreversible: the workspace stops serving all requests, and its files and batch results are no longer reachable.